**Does a new extension process mean rewriting message handling?**

Dmitri maintains a Model Context Protocol (MCP) server for a logistics company. He hears that the project has changed how extensions mature and blocks out a week to update his request parser.

He can release that time. The change is SEP-3392, "Extension Lifecycle", a Process SEP created on 2026-09-25 that has reached Final status. It alters process only: no message on the wire changes, and extensions are negotiated as before.

Dmitri also has no sample code to look for, because a Process SEP like this one has no protocol reference implementation. What SEP-3392 lands at Final is documentation updates and moves of extension specifications into stage directories such as `specification/beta/` and `specification/stable/`. The SEP is kept as a historical record, so the current MCP specification remains his authority for protocol requirements.